**Where todo activity appears in the message stream**

To follow Claude's todo list in a Claude Agent SDK session that has the task-tracking tools, look at assistant messages and pick out their `tool_use` blocks. News about backgrounded commands and subagents travels separately, in the task system messages, which include `TaskNotificationMessage` in Python and `SDKTaskNotificationMessage` in TypeScript. This TypeScript fragment, placed inside a loop over `query()` messages, finds new todos:

```typescript
if (message.type !== "assistant") continue;
for (const block of message.message.content) {
  if (block.type === "tool_use" && block.name === "TaskCreate") console.log(block.input);
}
```